**We run self-hosted Claude Managed Agents with Docker Compose on a machine several teammates share. I stopped the stack for the weekend. Are the files our agents worked on gone, and could anyone else see them?**

Stopping the stack removes no volumes, so any files present when you stopped it are still there. Each session's `/workspace` files live in a volume on the Docker host, and they stay until the stack removes that volume.

As for visibility, every member of the host's `docker` group can read those files. That includes clones of private repositories that sessions used. Check who belongs to that group on the shared machine, because membership gives read access to the workspace contents.